**If we set Publishing to "Off" in Claude Enterprise, does that freeze company-wide skills completely? And what's at the other extreme?**

No, "Off" isn't a total freeze. It stops members from submitting skills or plugins to the organization library, the shared place from which a customization can reach the whole organization. Owners keep the ability to add skills for everyone directly.

The opposite end is "Open", where members' submissions can publish with no review. Between the two sits "Requires review", which holds each submission until someone with approval rights signs off on it.